**`--worktree` with a relative `--add-dir` in Claude Code 2.1.327**

`--worktree` combined with a relative `--add-dir` path changed in two ways in Claude Code 2.1.327 (November 17, 2026). When the added folder was beside the launch folder, the Bash sandbox received that folder, not one beside the worktree. When the path pointed above the launch folder, such as `..`, some starts gave the Bash sandbox, and a `--bg` background session, only the worktree.

```bash
claude --worktree --add-dir ..
```